**Waiting tool calls have no time limit on Bedrock**

A waiting tool call is one that a permission policy holds for approval. In Claude Managed Agents on Amazon Bedrock (beta), it pauses the session with no time limit. Two client actions end the pause: responding to the confirmation request, or interrupting the session. The sandbox may not last as long as the wait does. On Amazon Bedrock AgentCore Runtime, which runs the built-in tools in your AWS account and gives each session its own container, a long wait can outlast that container and the files in it.